A developer at a logistics firm, Amara, wrote a few tools for her Claude API app: one looks up shipments, one checks warehouse stock. She passes them to Claude along with whatever a dispatcher asks for and lets Claude work out what to do. A colleague asks when she plans to start "building a real agent."

She already has one. In an app built with the Claude API, an agent gives Claude a goal and a set of tools and expects Claude to figure out how to complete the goal through those tools. Supplying tools and letting Claude figure out the task is building an agent. The approach suits Amara because she isn't sure exactly what task dispatchers will bring. If she could picture the exact steps instead, a workflow, meaning a predetermined series of calls to Claude, would be the fit.